Sofia's internal tooling team has a rule: scheduled admin scripts may call only generally available (GA) methods. She has three Python jobs waiting on that rule. One exports usage statistics, one reviews caps on spending, and one audits which roles people hold.

Version 2.4.0 of the Anthropic Python SDK, released on 2026-11-02, added GA methods for analytics, spend limits and RBAC (role-based access control). Those three areas line up with her three jobs: analytics for the export, spend limits for the caps, and RBAC for the role audit. Sofia can set 2.4.0 as the minimum SDK version for the jobs and write them against the GA methods, which satisfies her team's rule.